**Linked runs in Daily bookends**

"Daily bookends," a Claude Cowork workflow of a morning briefing and an evening wrap, connects each run to the next. The wrap written in the evening feeds tomorrow's briefing, so carry-over items never drop. Each run also reads yesterday's file in the Daily folder, which lets context compound from day to day without the user having to explain it again.